**Settings and prompts: two ways to steer Claude Opus 4.8**

A developer on the Claude API can change how Claude Opus 4.8 behaves through request settings or through the wording of the prompt. The right choice depends on the problem.

Thinking is a matter of settings first. Claude Opus 4.8 does no thinking unless the request turns on adaptive thinking explicitly:

```text
thinking: {type: "adaptive"}
```

Depth of reasoning also starts with a setting. The effort parameter trades capability for speed and lower cost. When Claude Opus 4.8 treats a complex problem superficially, the recommended response is to move effort up to `high` or `xhigh`, not to write around the weakness in the prompt. A hard workload that is under-thought at `medium` follows the same order: increase effort first, and prompt directly when finer control is needed.

A latency requirement can reverse that order. If effort has to remain at `low`, a targeted instruction can push back against shallow reasoning:

```text
This task involves multistep reasoning. Think carefully through the problem before responding.
```

Tool use responds to explicit wording. A prompt can tell Claude Opus 4.8 at what point to use a tool and in what way. If web search tools go unused, for example, the prompt should make clear why searching is needed and how to do it.

Verbosity is a prompt matter as well. A specific habit such as over-explaining can be prevented with an added instruction. The form of that instruction counts: showing Claude Opus 4.8 a sample at the desired level of concision tends to work better than showing bad samples or listing what to avoid.